During an outage review, a backend developer named Sam asks Claude in the team channel to pull traces and check an SLO, which works. He then asks Claude to create a Datadog user for a new hire, and Claude can't make the call.

That is how the Claude Tag Datadog connector is created. It comes with path prefixes, which set the API routes that Claude may call through it, and they cover Datadog's read and query routes: metric, log, trace, and RUM queries, monitors, downtimes, dashboards, SLOs, notebooks, events, hosts, service definitions, and incident search.

The prefixes don't cover Datadog's key, user, integration, or log-configuration management routes, so Claude can't call those through the connector. An admin can allow another route by editing the credential under **Organization settings > Claude Tag > Claude's connectors**.